"3-6 months to days" is the headline figure in one Anthropic customer case study, and it refers to how long carbon credit verification takes. The case study attributes the drop to an automated verification system that uses Claude, and it reports two financial effects: revenue was recognized sooner and cash flow improved. The system belongs to Charm Industrial, a company that sells carbon removal credits.